A developer has been asked to make her company's assistant produce decks and workbooks that people would actually send to a client. She can write the file-handling code, but she is unsure how to teach the system what a good slide looks like.

Anthropic's pre-built skills address this gap, according to Anthropic's Box case study. The skills for PowerPoint, Excel, Word and PDF deliver packaged expertise: they encode what makes a slide visually appealing, how to structure analytical spreadsheets, and how to handle complex Word edits cleanly. Box turned to these skills through Anthropic's Skills API when it added document creation to the Box Agent, its AI agent, and used them for the generation itself. The case study credits the pre-built skills with making Box's speed possible, as Box reached a customer-facing capability in weeks.